The `modernize-transform` command of Anthropic's Code Modernization plugin sets rules for work that Claude starts along the way. Every subagent, meaning a helper agent that Claude spawns, is to run in the foreground, and Claude is to wait for its result and never end its turn while one is still running. Before finishing, Claude is also told to stop any server or other process it launched, such as a legacy app on a local port or a watcher, and to say that it did.